Step 3 of the `hiring-review` skill, in the employment-legal plugin of Anthropic's claude-for-legal repository, deals with restrictive covenants in an offer. It distinguishes non-compete, customer non-solicit, employee non-solicit, confidentiality/trade-secret and IP assignment covenants, noting that each has its own rules. Claude is told, "do not rely on prior memory of which states permit non-competes," since the skill says enforceability has shifted in multiple states in recent years through legislation, agency action and litigation.